**`sampling.context` in MCP 2026-07-28 `ClientCapabilities` (deprecated)**

`context` is an optional sub-field of the `sampling` client capability in the Model Context Protocol (MCP) schema, version 2026-07-28. It indicates whether the client supports context inclusion via the `includeContext` parameter when sampling from an LLM:

```json
{ "sampling": { "context": {} } }
```

If a client does not declare it, servers SHOULD only use `includeContext: "none"` or omit the parameter. This declaration is deprecated, and so is `sampling` itself as of protocol version 2026-07-28 (SEP-2577).